**Wiping the slate when some notes are invisible**

New to a ski-resort lift-pass app, a developer plans to reset every old security status in claude.ai and start fresh. None of the entries shows any written note, so the reset looks harmless. The entries predate data-handling settings that stop the organization from saving comments, an effect that the settings of a HIPAA-ready Enterprise plan can have.

The reset could destroy text she cannot see. Each entry is a Security posture attestation, recording how the organization stands on a control, and one made before those settings applied might have a hidden comment, a saved written answer that the page conceals. Clearing the attestation deletes that comment. Attesting again can delete it too, if the save is not refused. If the organization might need the comment, she should contact its Anthropic account team before doing either.